**Briefing: why /alts-brief writes the brief before its questions are answered**

The /alts-brief skill in Anthropic's Claude for Financial Advisors plugin prepares an advisor for a review of a client's alternative investments. Two of its rules operate together. Claude may not invent data, and in the cases below it may not stall for lack of it.

**The sourcing limit.** Commitments, net asset values, capital calls, distributions, fund names and metrics must come from a platform read (iCapital, Addepar or CAIS), a fund document or the advisor. Guesses, prior briefs and knowledge of the manager are excluded.

**No platform connected.** When every alts read returns `NOT CONNECTED`, the Connector Placeholder Convention gives Claude this line: "This is where I'd make a call out to [platform] to pull [client]'s alts positions once that connector is available." Claude then offers a fallback, in which the advisor uploads a PDF or CSV statement or export, or pastes position details. The brief is written immediately. One row of "— pending [source]" cells stands in for the positions, each flag states what it is missing, and the questions sit in the close once the file exists. The skill puts it this way: "A brief that is all pending rows is still the deliverable; a question with no brief behind it is a stall." Material that the advisor supplies later leads to a fresh pass over the same brief.

**An unclear lookback window.** Recent capital calls and distributions are reported since the last brief by default, or over the trailing 12 months for a first brief. If Claude cannot tell which case applies, it is to use the trailing 12 months, disclose that beside the activity, and raise the question in the close.